**Q: Can I reuse my Claude Haiku 4.5 token measurements for Claude Haiku 5.5? Text is text, surely.**

Those measurements will come in low, for two reasons. Claude Haiku 5.5 uses the newer tokenizer shared with Claude 4.7 and later models, and it counts identical text as approximately 30 percent more tokens than Claude Haiku 4.5 does. The exact increase depends on the content.

Multi-turn conversations grow further. Claude Haiku 5.5 keeps thinking blocks from all earlier assistant turns in context and counts them as input tokens, whereas Claude Haiku 4.5 kept only the latest turn's blocks. Recount your prompts, then revisit your `max_tokens` values and cost estimates.